**Q: My agent spends most of its time hunting for information, and token use matters to me. Why do people bring up Claude Sonnet 4.6 for this?**

Agentic search was the highlighted gain at its launch. Anthropic released Claude Sonnet 4.6 on February 17, 2026 and said that it delivered improved agentic search performance while consuming fewer tokens. It was positioned as the latest balanced model at the time, combining speed and intelligence for everyday tasks.

Sonnet 4.6 launched with extended thinking support and a 1M token context window. That window was in beta on release day, and it left beta for Sonnet 4.6 on March 13, 2026 at standard pricing.